**Q: In Warp's self-improvement loop, the improver kicks in after every task to patch the agent, doesn't it?**

A: It doesn't. Warp's outer skill, called the improver skill, functions as an observer agent that runs on a schedule rather than per task. Skills here are files that encode knowledge for an agent, and the improver's job is to refine the base skill, the file holding the domain knowledge and instructions that the working agent uses. On each scheduled run the improver does three things. It pulls the human feedback that has accumulated, it compares what the agent suggested against how humans responded, and it proposes a small, focused edit to the base skill.